**A new prompt made results worse: how to go back**

Suppose v2 of a ticket-triage prompt starts misrouting billing tickets. In Claude Managed Agents the earlier prompt still exists as version 1 under the same agent ID, so recovering takes no deployment. The remedy is to re-pin: callers pass the older number in the `agent` argument of `client.beta.sessions.create` (Python SDK).

```python
PINNED_VERSION = 1  # was 2
client.beta.sessions.create(
    agent={"type": "agent", "id": AGENT_ID, "version": PINNED_VERSION},
    environment_id=ENV_ID,
)
```

`ENV_ID` names the Environment the agent runs in. A bare `agent=AGENT_ID` string would still resolve to the latest version, which is the regressed one.